# Three ways a Claude Tag channel setting gets its value

Claude Tag settings can be set on a Slack channel and at settings levels above it. The `anthropic_beta_claude_tag_slack_channel` data source in the Anthropic Terraform provider (public beta) exposes six of them under `settings`, and they do not all combine across levels in the same way.

| Rule | Settings | How the value is reached |
|---|---|---|
| Nearest level decides | `enabled`, `environment_id`, `guest_policy`, `model` | The closest settings level that sets the value wins. |
| Levels add up | `instructions` | The text of every level that sets it is joined, broadest first. |
| Channel only | `reply_mode` | Only a channel stores one, and no level passes one on. |

Within the first group, `enabled` says whether Claude is on. The `model` setting holds a model identifier or the name of a model line, and when no level sets it, Claude uses the product's default model.

Instructions differ because a narrower level does not replace a broader one. A channel's own text is joined after the text from the broader levels.

The `reply_mode` setting describes how Claude takes part in the channel, through one of `always_awake`, `automatic`, `mention_only` or `thread`. It is always null on a workspace.

Whether these rules show in the output depends on `include_inherited`. With `true`, `settings` holds what applies after the levels above the channel are considered, and every member of `sources` names the originating level. With `false` or no value, `settings` holds only what the channel stores.